**`--strict-mcp-config` under a managed MCP configuration**

In an environment with a managed MCP server set, the Claude Code flag `--strict-mcp-config` amounts to a request to replace that set. Claude Code doesn't permit this while a `managed-mcp.json` file that it can read and parse is deployed. If a user passes the flag under those conditions, Claude Code exits at startup. The outcome is the same on a workstation and in a cloud session.